Three threads work side by side in a supply-chain analysis tool, each checking a different supplier. The developer added up how long each thread was busy and got a much larger number than the session itself reported. Which one is runtime cost based on?

On Claude Managed Agents, it is the session's number. The `session.usage` event, a snapshot of the session's cumulative usage, has a field called `active_seconds`. It counts overlap between concurrent threads only once, so a stretch in which all three supplier threads were active together adds to the total a single time. Runtime cost is priced on this figure.

Each thread's own `usage` also has an `active_seconds` value, which is useful for seeing which supplier check ran longest. A sum of those values counts shared stretches repeatedly. For cost reporting, read `active_seconds` from `session.usage` or from the session object's `usage` field.